**Q: Chatty question, sorry! A user clicks "stop" in my app while an MCP call is running over Streamable HTTP. Do I need to send `notifications/cancelled`, or can I just hang up?**

Hanging up is enough. Model Context Protocol (MCP) specification revision 2026-07-28 made closing the SSE response stream on Streamable HTTP cancel the request (SEP-2575). Servers MUST treat a client disconnect as cancellation, and a `notifications/cancelled` message is neither required nor expected on that transport. Keep the stream open for as long as you still want the result, because any client disconnect counts as cancellation. If the user later wants the call after all, send a new request with a new request ID.